**On-call runbook: a risk detection email has arrived**

Risk detection is the feature of self-hosted Claude Managed Agents servers in which Claude reviews agent sessions daily. This runbook is for the person who receives its email.

**Why you got it.** An email goes out when a daily check finds new high-risk sessions or pauses an agent. Delivery depends on a mail server having been connected to the Managed Agents server, which is a one-time step.

**1. Read the finding.** It states what the agent did, presents the evidence, and recommends a fix. The categories checked include credential misuse, sandbox escape, data exfiltration, and prompt injection.

**2. Note the risk level.** The level reflects both the action and how far the agent got with it. High risk covers an agent that did something risky, found a way to do it, or attempted to. Medium risk covers an agent that tried something risky but was blocked. Look through the medium-risk sessions as well, even though high-risk ones triggered the email.

**3. Find out whether the agent is paused.** Where automatic pause is on, the server pauses an agent once a check finds three or more high-risk sessions in 24 hours. It does not come back on its own: an administrator has to resume it.

**4. Decide whether to pause it yourself.** You can pause a flagged agent manually. A pause stops the agent's running sessions, so weigh the work in progress against the behavior in the finding.

**5. Check again if needed.** To avoid waiting for the next daily check, click **Run check** in the console on your server.